A backend developer at a tutoring marketplace has only a session's ID in his database and needs the passcode and title before a student can be let in. He wants to know which call to make and which fields to keep.

The partner-built Zoom plugin in anthropics/knowledge-work-plugins answers this in Pattern 3 (REST API + Meeting SDK events) of its guide "Retrieve Meeting Details and Subscribe to Events". The backend sends a GET request to Zoom's meetings endpoint with an access token in an `Authorization: Bearer` header, then keeps four fields from the response: `id`, `password`, `topic` and `join_url`.

```javascript
async function getMeetingDetails(meetingId) {
  const token = await getAccessToken();
  
  const response = await axios.get(
    `https://api.zoom.us/v2/meetings/${meetingId}`,
    { headers: { 'Authorization': `Bearer ${token}` } }
  );
  
  return {
    id: response.data.id,
    password: response.data.password,
    topic: response.data.topic,
    join_url: response.data.join_url
  };
}
```

Here `getAccessToken()` is a helper that returns the Zoom access token.